**MCP Apps SDK example servers in Claude Desktop**

The MCP Apps SDK's example servers are finished MCP Apps, meaning MCP servers whose tools come with interactive UI. One of them can be run locally and connected to Claude Desktop through the desktop app's configuration file. This route involves no hosting, so it needs neither a public HTTPS URL nor a tunnel. It suits a developer who wants to watch an MCP App render in a Claude conversation before deploying a server of their own.